**Q: My understanding is that the international-expansion skill in claude-for-legal supports Legal, Finance and HR and doesn't take over their jobs. Is that right, and what does it produce?**

That's right. The international-expansion skill in Anthropic's employment-legal plugin states that it doesn't replace any of those functions. Its work has four parts. It maps the terrain of an international hiring project. It drafts the right questions for each stakeholder. It produces a briefing request that walks outside counsel through the country-specific issues. Finally, it creates a tracker that keeps the project moving across sessions. Legal, Finance and HR keep their roles in the expansion.